**Four needs of large organizations that Claude addressed in 2024**

Integration with specialized applications was handled through tool use, and sensitive information was covered by enterprise-grade security and data handling. A context window of 200K tokens and support for multimodal input completed the list. These were among the enterprise capabilities of Claude named in a reference answer from the evaluation set of the Claude Cookbook's RAG (retrieval augmented generation) guide. The description dates from July 2, 2024, and applies to older models, from a guide whose recorded run relied on Claude 3 Haiku and Claude 3.5 Sonnet.